**Which inputs does `forward_bugs_to_engineering` take? All mandatory?**

It takes four inputs, and three are mandatory. In the email-agent demo of anthropics/claude-agent-sdk-demos, this TypeScript action template (a one-click operation that forwards a bug report) declares its inputs in `parameterSchema`, a JSON schema of `type: "object"`. `emailId` is a string identifying the bug report email to forward, `priority` is a string, `affectedFeature` is a string naming the feature or component affected, and `reproducible` is a boolean. Because `reproducible` is absent from `required`, it is optional.

```typescript
parameterSchema: {
  type: "object",
  properties: {
    emailId: { type: "string", description: "Bug report email to forward" },
    priority: {
      type: "string",
      description: "Bug priority level",
      enum: ["P0 - Critical", "P1 - High", "P2 - Medium", "P3 - Low"]
    },
    affectedFeature: { type: "string", description: "Which feature/component is affected" },
    reproducible: { type: "boolean", description: "Whether the bug is reproducible" }
  },
  required: ["emailId", "priority", "affectedFeature"]
}
```